Client-side pruning rewrites earlier turns of a Claude API conversation: once a work phase completes, the client collapses bulky tool results to one-line extracts. On models that run the preserved-thinking check (listed on Anthropic's Preserved thinking page), that rewrite invalidates every later thinking block, and there is no workaround. For those models the approach is to size tool results and images before the first request that carries them, then clear later through server-side context editing or compaction.